**Q: What does NEC mean by "Client Zero," and what does it have to do with Claude?**

Client Zero is NEC's name for its practice of being its own first customer. NEC, a Japanese launch partner of Anthropic's reseller program for the Claude Partner Network, said it uses Claude company-wide as part of that practice. In its statement on the program, NEC said that together with Anthropic it is helping Japanese enterprises and public sector customers move AI into production with Claude. It said it combines its systems integration and security expertise with the lessons it has drawn from that company-wide use.